Before closing the ticket, a chip design firm's platform lead asks for evidence that the retired cluster holds no trace of the stack that connected Claude to the simulation queue. An early setup attempt in that cluster had failed.

After deleting the Secrets of a removed Helm install of a Claude Enterprise MCP tunnel, list what remains, using that install's own cluster context and name:

```bash
kubectl -n mcp-tunnel get pods,secrets
```

Nothing from the install should appear, apart from any renewal pods that stay on Argo CD. A failed setup Job or its pods can remain. In that case, remove the Job and its objects:

```bash
kubectl delete job,sa,role,rolebinding,netpol -n mcp-tunnel \
  --field-selector metadata.name=mcp-tunnel-setup
```

With Argo CD, if an object stays, remove its `argocd.argoproj.io/hook-finalizer` finalizer, for example with `kubectl edit`.